A Rust maintainer is implementing a new Model Context Protocol (MCP) feature. The only working example is in TypeScript, so she reads it line by line and still can't tell which choices are required and which are one author's interpretation.

SEP-2484 (created 2026-03-27) holds that a reference implementation is not enough. It proves that the feature can be built, as one valid interpretation. A conformance test defines what every implementation must do, expressing the normative requirements as executable assertions. For that reason, Standards Track SEPs (MCP proposals) that change observable protocol behavior need a conformance scenario before reaching `Final`.

She should run that scenario against her Rust code and treat it as the executable target. If her careful reading of the prose disagrees with the test, the disagreement can surface an ambiguity in the specification itself.